**I've set `CLAUDE_CODE_SKIP_BEDROCK_AUTH` and my gateway token, but Claude Code seems to be sending my Bedrock API key to the gateway. Shouldn't skip-auth have stopped that?**

It doesn't cover that case. Check whether `AWS_BEARER_TOKEN_BEDROCK` is set in your environment. That variable holds an Amazon Bedrock API key, and whenever it has a value, Claude Code puts that key in the `Authorization` header and your gateway token is not sent there. Setting `CLAUDE_CODE_SKIP_BEDROCK_AUTH` does not change this.

So when you reach Amazon Bedrock through an LLM gateway (your organization's proxy to the model provider) that issues its own credential, leave `AWS_BEARER_TOKEN_BEDROCK` unset. Keep `CLAUDE_CODE_SKIP_BEDROCK_AUTH=1`, and put the gateway's bearer token in `ANTHROPIC_AUTH_TOKEN`.